**Plugin bundle and MCP connector submissions**

A plugin bundle is the form in which a Claude plugin is submitted to the Claude directory. Developers listing a plugin should make a second submission as well: the plugin's MCP server, entered as an MCP connector. The connector submission gives the developer's organization the connector's listing and its dashboard, and it makes it possible to pair the plugin listing with the connector listing.